**Two guards against overspending on a wiki build**

Spending on a wiki build is checked once before work begins and limited again while it runs. The first guard is a list-price estimate for the selected corpus, printed for any corpus tier by the notebook cell that creates the agents; an estimate above the budget halts the notebook. The second is a cap on the build session, where the Claude Managed Agents platform stops starting new work, accurate to within one model request for each working agent. Both rely on `BUDGET_USD` in the knowledge-wiki quickstart from anthropics/claude-quickstarts.